A construction-estimating software company reuses an old prototype project on Google Cloud to serve Claude to contractors. Someone changed model settings there months ago. The team expects retained requests to land in its own bucket and wants to know whether those old settings matter.

They can. Enterprise Frontier Safeguards (EFS), a beta feature that Google Cloud calls Preview, stores retained prompts and responses in the platform's Cloud Storage bucket. Before turning it on, Google's data retention setting and data sharing setting must both be off for Claude models in every linked project. Otherwise, Anthropic can retain that project's requests outside the bucket.

New projects start with both settings off and can skip this step. In the reused project, the team turns them off with `setPublisherModelConfig` for each model and endpoint where either is on. A company in the Cyber Verification Program asks its Anthropic account team before changing either setting.